When two ledgers or two CRMs are connected, Anthropic's small-business plugin needs to know which one totals should be drawn from, and the owner is the person who decides. The choice of this source of record holds for the rest of the session and can be saved in the business context. It is collected through a multiple-choice question at Step 5 of the router, the part of the plugin that picks a skill from a plain-English request.